**If I stitch together every Claude Tag transcript for a channel, do I get the channel's full history?** I'm fairly new to this and it seemed like a neat shortcut.

You don't. A Claude Tag transcript, which Claude Enterprise organizations fetch from the Compliance API's remote session endpoints, records a single conversation with Claude: user prompts, assistant responses, and tool calls and results. Claude doesn't receive every Slack post, and a post that never reached Claude can't show up in any session, however many you combine. A transcript also doesn't include every message that Claude did receive.

When you need every post, keep your Slack history itself and treat the transcripts as the record of Claude's sessions.